**`git config --system` for plugin marketplace clones**

`git config --system` writes a setting to git's system-level configuration file, the one Claude Desktop on 3P reads when it clones a git plugin marketplace (a repository with a catalog of Claude plugins). Any setting the clone needs, such as `http.sslBackend`, goes in that file on each device, because settings made with `git config --global` are skipped. On Windows, open a terminal as an administrator and write each setting in this form:

```powershell
git config --system <key> <value>
```